A research engineer with a GPU machine wants a fair first trial of a protein-binder design guide, without the answers lying where the assistant could read them.

For a first run of the Binder Gauntlet guide (anthropics/life-sciences) on its PD-L1 sample, the working folder receives `target/`, `controls/` and her `TOOLS.md`, the file that tells Claude how to call each tool on her machine. The quickstart sets these up:

```bash
git clone https://github.com/anthropics/life-sciences ~/life-sciences
mkdir ~/binder-run && cd ~/binder-run
sh ~/life-sciences/binder-gauntlet/sample/fetch-sample.sh
cp ~/life-sciences/binder-gauntlet/TOOLS.md.example TOOLS.md
```

The answer key, `ground-truth.yaml`, is not copied. It stays in the repository, and the sample README warns not to open it or put it where the session can read it before a run. She then follows section 7 of the guide and afterwards scores the run against `ground-truth.yaml` and `rubric.md`.